# Decision Guide: Choosing an Effort Level for Claude Sonnet 5.5

Thinking on Claude Sonnet 5.5 (`claude-sonnet-5-5`) is adaptive. A Messages API request switches it on with one parameter and tunes its intensity with another, called effort. In the Anthropic Python SDK the pair looks like this:

```python
thinking={"type": "adaptive"},
output_config={"effort": "high"},
```

**Which values are available?** There are five: `low`, `medium`, `high`, `xhigh` and `max`. They express how hard Claude Sonnet 5.5 thinks.

**Do you have no particular preference?** The default is `high`, so that is the level in force unless another one is chosen.

**Is it acceptable for an easy request to get no thinking?** If so, the lower levels remain an option. At lower effort, adaptive thinking on Claude Sonnet 5.5 may skip thinking entirely when a request is easy. Code that reads such responses should not assume that a thinking block, the response block that holds reasoning, is present.

**Do you need thinking blocks to examine, as in a demo or a test?** Consider `xhigh`. The Claude Cookbook notebook on extended thinking with tool use selects that level because it makes the notebook's small examples reliably produce thinking blocks. That observation concerns those examples and is not a guarantee for every prompt.

**Is effort the only lever?** The wording of the request matters too. When a weather tool is available, a plain question about the weather in Paris usually sends Claude Sonnet 5.5 directly to the tool call without thinking. A request with a small decision that depends on the tool's answer, such as moving a dinner indoors, makes it reason beforehand.